**Q: No interactive login in my CI pipeline. How does Claude Code authenticate to Claude Models on Google Cloud (Anthropic managed) there?**

Use a service account key file. In the CI job (or the shell) that runs Claude Code, set `GOOGLE_APPLICATION_CREDENTIALS` to the path of the key file:

```bash
export GOOGLE_APPLICATION_CREDENTIALS="/path/to/key.json"
```

Claude Code then uses the file that the variable names. The gcloud CLI isn't a prerequisite for this method, since it is needed only for signing in with a Google account. The service account must still hold the `roles/claude.user` IAM role on your Google Cloud project.